The operations manager of a fraud team is willing to let an agent do the legwork on flagged transactions, but she wants a person to sign off before any risky call is final. Her developer's workaround is to have the agent write suggestions to a spreadsheet that someone checks later.

Claude Managed Agents has a built-in answer: the native `requires_action` gate, which pauses the agent for a human. The Claude Cookbook's fraud-review recipe for MongoDB Atlas and Managed Agents is built around it. The agent first reasons over what MongoDB retrieves. On risky calls it pauses at the `requires_action` gate and waits for a person. Then it writes its verdict back to MongoDB.

The developer can study the custom-tool handlers and the gate loop, which appear inline in that Python notebook. The database credential stays out of the agent context and sandbox throughout.